Someone developing a Lens for Snapchat or Spectacles may need a face mask, a texture, or a 3D model, and may also need to debug the Lens. One plugin in the Claude marketplace claims to address both needs. According to its listing, generative AI (GenAI) produces those three types of content, while AI-powered insights support debugging and analysis of the Lens. That plugin is the Lens Studio AI extension.